**One API for behavior, audits and tool access in Slack**

A platform engineer receives three requests in a week: adjust how Claude answers in the support channel, report which settings are in force across a workspace along with their origins, and let Claude reach the company's tools from a new channel. All three fall to the same interface. The first is a settings change, the second an audit, and the third uses a Claude Tag Bundle, a named set of tool access. The interface is the Claude Tag API, in beta and limited to Claude Enterprise organizations.